**How to delegate the verification setup when you are not the cloud admin**

Holding an Anthropic role that can link accounts does not give you rights in the cloud account. In Anthropic's Verification Portal, you enter the account's ID, and the portal shows a setup that grants Anthropic verification access. If someone else administers the account, your job is to pass the commands to that person.

**1. Find the right recipient.** For AWS, that is an account admin. For Google Cloud, it is a project owner. For Microsoft Azure, it is a directory admin and a subscription owner.

**2. Send the commands.** For AWS, click **Or use the AWS CLI** to display them. For Azure, add the directory (tenant) ID to your message and route the two commands by role: someone with a Microsoft Entra role such as Cloud Application Administrator takes the first, and a subscription owner takes the second.

**3. Tell the admin what the commands grant.** A Google Cloud project owner is giving Anthropic read-only access to the project's basic details and its IAM policy. An Azure admin is giving Anthropic the Reader role on the subscription. That role views resources and settings, along with some data such as logs.

**4. Wait for confirmation, then click I've granted access.** Click it when the setup has finished. Saving begins from that click, and the portal keeps the attempt in that one browser only, so return to the same browser to continue the link.